Expecting a crash whenever the coordinator said no, a wedding venue's developer wrote code to restart her seating-chart agent after each denied action. That recovery code has nothing to do.

In the computer toolset, in beta in the Claude Python and TypeScript SDKs, `confirm` is the callable that approves or refuses each call. A refusal doesn't end the run. The refused call receives an error result, and the loop carries on. If the coordinator turns down a `type` call that would have entered the wrong table name, the model, for example `claude-opus-5-6`, reads this text:

```
The user did not grant permission to run 'type'. Do not retry it unless the user asks you to.
```

The developer can remove the restart logic and simply return `False` (`false` in TypeScript) from `confirm`. She should expect further calls after a denial, each of which goes through `confirm` as well.